Typed request structs fix the type of each field, yet you may want the body sent to the Claude API to hold something different. The Anthropic Go SDK allows that through a map of extra fields, whose values win over any struct field with the same key:

```go
// p is an illustrative request struct; the API specifies an int for "x"
p.SetExtraFields(map[string]any{"x": 0.01})
```

A security warning applies: the data in the map must be trusted. Request structs expose this ability as the method `.SetExtraFields(map[string]any)`.